Claude Platform on AWS, the Anthropic-operated AWS offering, has one firm gap and two open questions. The gap is fast mode, which is not supported there. The open questions are server-side `fallbacks` and cache diagnostics: both are unconfirmed, meaning not verified either way, because the docs page for each feature does not name the platform. The recommended handling differs. For fallbacks, use the SDK middleware. For cache diagnostics, test the `diagnostics` object on the platform before an application relies on it.